Searching, querying and retrieving account for eight tools in one public sector sales plugin for Claude. Retrieval is covered by `get-document`, `get-entity-research` and `get-radar-profile`. On the search and query side there are `search-api`, `search-contacts`, `search-documents`, `search-entities` and `query-graphql`. These eight belong to the 24 tools listed for Pursuit in the Claude marketplace on claude.com.